**Are the `query` and `body` request options merged with a method's normal arguments?**

*Quick check before I rely on this in `@anthropic-ai/sdk`. I expect that whatever I put in those options gets layered on top of what the method already sends.*

No merge happens in the Anthropic TypeScript SDK. Both options, passed in a call's last argument, replace what was there.

With `query`, any query parameters that the method sends are replaced, so repeat them inside your `query` object next to the new ones. With `body`, the whole body is swapped out. On `client.messages.create()` that means `model` and `messages` are dropped from the request.

To add one undocumented field to `client.messages.create()`, write it among the regular parameters and mark it with `// @ts-expect-error`, which leaves `model` and `messages` in place.